Before a board meeting, a trustee of a family foundation hears about an AI tool that reviews applicants' finances. She wonders whether anyone beyond its maker has really used it. The tool is Grant Guardian, built with Claude by the Patrick J. McGovern Foundation, and the foundation's Claude Enterprise case study gives two measures of its use. The first concerns volume: the foundation processed hundreds of grants after launching Grant Guardian. The second concerns reach: over 100 philanthropies across the United States were using it. United Way affiliates are named among those users. When the trustee reports back, she can cite both figures as claims from the case study, keeping them apart, since one counts grants processed and the other counts funders using the tool.